**Resumption token lifetime**

A resumption token is the value that the Claude API returns in `stop_details.resumption` when a turn pauses under Resumable Messages, a beta feature that spreads one assistant turn across several requests. Sending it back as `resumption.token` lets Claude continue from where it stopped. The token expires after 24 hours, so an application that stores it for a later request has to use it within that time.